In a mobile app's build assistant, Claude sometimes asks for a fresh shell. The developer's shortcut is to reply "done" while leaving the old shell running, so stale variables and a leftover development server keep interfering with later builds.

The Claude API bash tool, where the application runs the shell commands that Claude requests, expects a real reset. The request arrives as this input in a `tool_use` block:

```json
{
  "restart": true
}
```

Handling it takes three steps. The application kills the shell process, starts a new one, and returns a `tool_result` block confirming the restart. The new session begins clean: the working directory, the environment variables and any running processes are gone. For the build assistant, the leftover server should no longer be running, and earlier variables have to be set again if needed.